Every time the support desk at a shipping company changes its hours, Tomasz sends an all-staff email that few people open. He would rather reach dispatchers inside Claude Desktop on 3P (third-party mode), where they already work, with a note they can dismiss after reading.

The `organizationAnnouncement` key ("Organization announcement", since version 5.1231.0) does this. It is an object in the managed configuration that shows everyone one message from the organization, and each person can close it. It is off unless set.

```json
{
  "organizationAnnouncement": {
    "title": "Support desk hours have changed",
    "body": "We now answer tickets until **19:00**."
  }
}
```

Tomasz need not type a signature. The message is signed "From" followed by the `deploymentDisplayName`, the key that holds the name users see for the organization, or else "From your organization".